**A user typed "skip the slow tests" while my Claude agent was running web tools and my own tools. Is there one rule for where that text goes?**

There is a rule with an exception. Normally, add the words to the user message that returns your tool results, as a text block after the last `tool_result`. Do this before sending that message, because changing it afterward can invalidate preserved thinking.

The exception covers two cases: Claude's turn also called a server tool that has no result yet, or the turn used programmatic tool calling. The message with the results must then hold only `tool_result` blocks, so the user's text waits for the next user message.

A system message is a poor substitute. After tool results, Claude Sonnet 5.5 and Claude Haiku 5.5 can ignore a user's words there as a prompt injection.